**Why Code sessions still remember after memory is turned off**

An organization on Claude Desktop on third-party (3P) may notice that tasks, chats, and scheduled tasks, inside projects and outside them, no longer read or write memory notes, yet Claude Code still has its memory in Code sessions. That split is expected. The setting behind it is the `mcp__memory` entry in the `disabledBuiltinTools` key (Claude Desktop 19.9903.0 or later), and its reach ends short of the memory that Claude Code maintains in Code sessions.